A recruiting tool turns résumés into structured records with Claude. In some modules the developer describes the desired shape with a model class, and in an older module she wrote it out by hand as a dictionary. She is upgrading the `anthropic` Python SDK from 0.x to 1.x and would like to avoid rewriting code that still works.

Both styles use the name `output_format`, but the upgrade treats them differently. The helper argument `output_format=Model`, where `Model` is her class, is unchanged in 1.x. Raw `output_format={...}` dicts are the affected form.

```bash
rg -n -F output_format src/
```

For each hit she looks at the value being passed. A model class given to the helper means no edit is needed. A raw dict goes on her list of call sites to change, including one that was built earlier and stored in a variable.